# Design note: what an MCP client tells Claude, and what it removes

The Python chatbot from the Model Context Protocol (MCP) client tutorial sits between an MCP server and Anthropic's Messages API. It makes four choices about awkward outcomes, and three of them favour giving the model information.

**Unusable content is marked.** A tool may return something Claude cannot take, such as audio. Discarding it would hide from the model that the tool produced anything, so the client substitutes a text placeholder naming the block type:

```python
content.append({"type": "text", "text": f"[unsupported result type: {block.type}]"})
```

**Structured data fills in for missing text.** An MCP result can carry `structured_content`, data that the application can use directly. When that field is set and the result has no non-empty `TextContent` block, the client serializes it for Claude:

```python
if result.structured_content is not None and not has_text:
    content.append({"type": "text", "text": json.dumps(result.structured_content)})
```

**Rejected tool calls are reported back.** If `call_tool` raises `MCPError`, the query continues. The client answers the `tool_use` block (Claude's request to run the tool) with a `tool_result` that carries the matching `tool_use_id`, the error message and `"is_error": True`. That gives the model the chance to fix its call, and it satisfies the rule that no `tool_use` goes without a result.

**Refused queries are the one thing erased.** When `stop_reason` is `refusal`, the user is told that the model declined, and the history is cut back to the length it had before the query was added. A later question then does not carry the refused one along.

```python
if response.stop_reason == "refusal":
    del self.messages[history_length:]
    final_text.append("[The model declined to answer; the query is not kept in history]")
    break
```